Suppose an MCP (Model Context Protocol) server connects to a client that declares `ClientCapabilities.sampling`, or a client connects to a server that declares `ServerCapabilities.logging`. During the deprecation period, correct handling of such a capability is mandatory (MUST), and a warning at negotiation, placed somewhere like logs or developer tooling, is recommended (SHOULD). Both rules cover the Roots, Sampling and Logging capabilities deprecated by SEP-2577, the Final proposal created 2026-04-14.